Duplicate dispatch of a single call happens in two familiar places in Claude API client code: hedging logic, which fires one request twice, and retry logic, which sends a call again. Either one collides with the feature that stops an application from re-uploading its conversation history on every turn. That feature is the message thread, under which each call after the first sends only what is new, and it does not sit comfortably alongside hedges or client retries.